Among the 18 tools of the Product Hunt plugin for Claude, four are named for search and discovery: `find_alternatives`, `find_investable_startups`, `search_launches` and `semantic_product_search`. They belong to a plugin whose marketplace listing offers software discovery across more than a decade of Product Hunt launch history, along with shortlisting of recent startups for investment research.